GC AI is a platform for in-house legal teams whose proprietary workflows use Claude as their intelligence layer. The Claude customer case study on the company says that, as Claude's capabilities continue to advance, GC AI keeps leveraging those improvements into deeper, more specialized legal workflows. In the case study's words, these are workflows "that a horizontal AI tool cannot replicate."